**Deciding for yourself when Claude Code flags a request**

If you would rather choose between rewording a prompt and changing models, Claude Code can stop and wait whenever a safety classifier flags a request that would otherwise move to a fallback model. During the pause you either edit the prompt and retry or accept the switch. Turn this on by running `/config`, selecting **Switch models when a message is flagged**, and picking **Ask each time**. Putting `switchModelsOnFlag` at `false` in a settings file has the same effect. Subagents started with the Agent tool and non-interactive runs don't show the prompt.